**The `READY` column for tunnel gateway pods**

`READY` is the column to read when you list the gateway pods of a Claude Enterprise MCP tunnel on Kubernetes. In a healthy deployment it says `2/2` for each pod, with no exceptions. The listing uses the `mcp-tunnel` namespace and the gateway label:

```bash
kubectl -n mcp-tunnel get pods -l app.kubernetes.io/component=gateway
```

This is only one part of the connection check. The tunnel's domain and certificate are proven correct later, by a tool call through a connector.